Aisha's team at a game studio sketched a coding pipeline on the whiteboard: one AI to plan, one to write, one to check, one to revise. It looks tidy, and she wants to know what could go wrong. Anthropic's article "Building multi-agent systems: When and how to use them" describes this arrangement. Anthropic observed teams build separate agents for planning, execution, review and iteration, only to discover that they lost context at each handoff and spent more tokens coordinating than executing. The article also warns that every additional agent in a multi-agent system is another potential point of failure, another set of prompts to maintain and another source of unexpected behavior. Aisha's four boxes would mean four sets of prompts, four places to fail, and a chance of lost context each time work passes between agents.